Training plans in a swim-coaching app are written by one model that can turn to another for a second opinion. The developer upgrades the writer to Claude Sonnet 5.5, leaves the consultant on Claude Opus 4.8, and every request returns a 400.

This arrangement uses the advisor tool. The model doing the work is the executor, and the advisor tool's `model` field names the model that it consults. With a Claude Sonnet 5.5 executor, five values of that field are rejected with a 400: Claude Opus 4.8, Claude Opus 4.7, Claude Opus 4.6, Claude Sonnet 5 and Sonnet 4.6.

Dropping back to Claude Opus 4.7 or trying Claude Sonnet 5 would therefore fail the same way. The developer has to change the advisor's `model` away from all five whenever Claude Sonnet 5.5 is the executor, which makes the two settings worth reviewing together during an upgrade.